**New to the Zoom Meeting SDK on Android. Which keys, tokens and IDs do I need to have lined up?**

The Android preflight runbook in the partner-built Zoom plugin for Claude (anthropics/knowledge-work-plugins) lists what to confirm. You need the Meeting SDK app credentials, which are the Client ID and Secret. You also need a Meeting SDK signature/JWT, and it is generated by your backend. The meeting itself is identified by `meetingNumber` and its password. The last item is a ZAK, a credential used for host start flows, and the runbook calls for it only when needed.